**assistant-ui quickstart for Claude Managed Agents**

The assistant-ui quickstart is a runnable spreadsheet analyst in a chat built from assistant-ui primitives, backed by Claude Managed Agents (beta). Sessions, the running agent instances that hold each transcript, serve as the thread list. One reducer turns the session event log into the messages and tool cards that the chat displays. The application is in the `anthropics/claude-quickstarts` GitHub repository under `managed-agents/assistant-ui`.